**Can the session continue after hitting a limit?**

Luis writes the orchestration code for a game studio's agents on Claude Managed Agents (beta, Claude API). His workaround throws away the whole session whenever a turn stops at a limit, and he wants to know whether that is necessary.

After a `session.error` event of type `tool_use_limit_reached_error` or `compaction_limit_reached_error`, the thread goes idle with `stop_reason: retries_exhausted`, and the next `user.message` event starts a new turn. He can therefore send another message instead of starting over.

His code must allow for three exceptions. A child thread terminates after going idle this way. If the session has `async_tools` enabled, the thread can stay `running` first. The thread can also go idle with `requires_action`, without terminating, if a tool call still waits on the client. Luis follows these changes through `GET /v1/sessions/{session_id}/events`.